A finance analyst asks the platform team for last month's Claude Code usage figures and assumes they can be pulled from Claude apps gateway, since the telemetry passes through it. The administrator, Ingrid, starts looking for a table or export on the gateway.

She won't find one. The gateway relays OpenTelemetry (OTLP) traffic from Claude Code clients verbatim to the destinations listed in `telemetry.forward_to`, and it doesn't buffer, aggregate, or store any of it. Where the data ends up depends entirely on the exporter configuration of the collector that receives it.

Ingrid should look at that collector instead. On AWS it could be the AWS Distro for OpenTelemetry (ADOT) collector, exporting to Amazon CloudWatch, Amazon Managed Service for Prometheus, or any OTLP backend, and that backend is where the analyst's numbers would be.